**I just came across Windsor.ai for E-commerce in the Claude marketplace and I'm curious. What sorts of questions could I actually put to Claude with it?**

According to the plugin's marketplace listing, you can ask Claude about sales, orders, average order value, top products and stock. The listing also names three topics tied to particular platforms: Amazon sales by ASIN (Amazon's product identifier), product issues in Google Merchant Center, and revenue from Klaviyo. A question such as "What was my average order value, and which were my top products?" falls within what the Windsor.ai for E-commerce listing describes.